"Lay the groundwork" opens the Claude Academy course AI Fluency for Scientists (beta). Its advice is to prepare before giving an AI any of your work: develop a plan for how you will collaborate with it and decide what data you feel comfortable sharing. Learners leave this part with an understanding of different approaches to collaborating with AI and with their own rules for what to share.